**User uploads their own style guide: tool result required?**

*I've read that files should reach Claude only via `tool_result` blocks. That seems heavy for a guide the user attached so that Claude would follow it, and for our team's locked-down instructions.*

The rule is narrower than that. It covers text that other people can edit and that your user would not expect Claude to trust, for example an `AGENTS.md` that others can change. Such text goes only in a `tool_result` block.

Neither of your cases fits. A file the user expects Claude to follow, like that style guide, can go in a user message. An instruction file that only you, the developer, control can go in a system message, where Claude follows it as your own instruction.